Finding no version of your own among a plugin's newer versions means you upload once more through Claude Platform's Plugins API. The check reduces the chance of a duplicate without removing it, because the earlier attempt might still turn out to be stored, leaving a pair of identical versions on the plugin. A single version cannot be deleted afterward. This is how the check ends for a failed Create a version request when it finds no match.